# Troubleshooting Prompts in a Python FastMCP Server

A prompt on a Model Context Protocol (MCP) server is a function that returns messages for Claude. The tool for examining one is the MCP Inspector: open the Prompts tab, choose the prompt, and fill in whatever parameters it requires.

## Python does not recognize `base`

The types `base.Message` and `base.UserMessage` live in a separate module, and importing `FastMCP` alone does not bring it in. Confirm that both lines are present:

```python
from mcp.server.fastmcp import FastMCP
from mcp.server.fastmcp.prompts import base
```

## The message contains the literal text `{doc_id}`

Run the prompt in the Inspector with a sample id. The Inspector displays the exact messages bound for Claude, with parameter values placed into the text, so a failed substitution is visible there. If the braces survive, check that the string has its `f` prefix. An f-string is what interpolates the parameter:

```python
def format_document(
    doc_id: str = Field(description="Id of the document to format"),
) -> list[base.Message]:
    prompt = f"""
The id of the document you need to reformat is:

{doc_id}
"""

    return [
        base.UserMessage(prompt)
    ]
```

## The function returns the wrong shape

Compare the last lines with the code above. For a function annotated `list[base.Message]`, the text is wrapped in `base.UserMessage(prompt)` and returned inside a list.

## You are unsure what Claude receives

Read the Inspector's output for the prompt. It shows precisely what will be sent, so you can review the wording after interpolation and edit the prompt text accordingly.